**Q: A teammate told me the Claude Code Action security review prompt goes beyond its OWASP list and also looks for things like hardcoded secrets and SSRF. True?**

Your teammate is right. After its "OWASP Top 10 Analysis" list, the example prompt for Security-Focused PR Reviews in the Claude Code Action solutions guide has a second group with five more checks for Claude:

```
## Additional Security Checks
- Hardcoded secrets or credentials
- Insecure cryptographic practices
- Unsafe deserialization
- Server-Side Request Forgery (SSRF)
- Race conditions or TOCTOU issues
```

Both items your teammate named are there: hardcoded secrets or credentials come first and server-side request forgery is fourth. The remaining three cover insecure cryptography, unsafe deserialization, and race conditions or TOCTOU issues.